**The setup failure where you keep your token**

Not every failed MCP tunnel setup in Claude Enterprise means that the setup token has to be replaced. Errors such as `it has no credential` or a 403 with `Permission denied` do call for a fresh token. One status instead asks you to let some time pass and then repeat setup with the token you already stored. That status is 503.